A product analyst counts how many answers an agent gives to real users each day. The total looks too high, and the developer supporting her suspects that turns raised by finished background jobs are being counted too. His first idea was to search message text for telltale phrases.

The TypeScript Agent SDK offers a direct check. To detect a task-notification turn, test `origin.kind === "task-notification"` on the `SDKResultMessage`. To see what raised the notification, read `origin.subkind`, where `scheduled-trigger` is one subkind.

```typescript
function isTaskNotificationTurn(result: SDKResultMessage) {
  if (result.origin?.kind === "task-notification") {
    console.log("Raised by:", result.origin.subkind);
    return true;
  }
  return false;
}
```

The `kind` value is written with a hyphen, unlike the underscore in the `task_notification` subtype of `SDKTaskNotificationMessage`. He filters these turns out of the daily count and tallies them separately by subkind.